No Claude Mythos model is listed for executor-and-advisor consultation on Claude Platform on AWS, although the Claude API lists several. AWS covers fifteen models, identical across Managed Agents and the Messages API: Claude Haiku 5.5 and 4.5; Claude Sonnet 5.6, 5.5, 5 and 4.6; Claude Opus 5.6, 5.5, 5, 4.8, 4.7 and 4.6; and Claude Fable 5.2, 5.1 and 5. These are the AWS models for the beta advisor tool, in which a faster model gets guidance from a more intelligent one mid-generation.